Deploying the offline installer for Claude Desktop on third-party (3P) begins with a check of the system requirements, followed by four steps:

1. Download the installer from a connected machine. For Linux, download the package's signature as well and check it.
2. Turn off automatic updates.
3. Turn off the model catalog or mirror it.
4. Bring the installer across your network boundary with your usual software-distribution process.